A platform administrator at a manufacturer keeps shared schema definitions on one company web host. Teams copy them by hand into every tool definition, and he would like the gateway to fetch them instead.

Model Context Protocol (MCP) proposal SEP-2106 (Final, created 2026-01-06) forbids automatic fetching of network `$ref` values, the JSON Schema references to other schemas. It does say that implementations MAY offer an opt-in mode that fetches non-local `$ref`s, so he should check whether his gateway has one.

Such a mode MUST be disabled by default. It SHOULD enforce an allowlist of hosts, or at minimum reject loopback, link-local and private network addresses. It SHOULD also apply timeouts and size limits and log the dereferenced URIs. For this administrator, that means turning the mode on deliberately, allowing only the schema host, and having a log that shows what was fetched.